Owen, an on-call engineer, has three loose ends after a rough release: an old function that should be retired, a suspicion that someone changed the database schema, and a type whose origin he cannot find. He does not want to memorize commands.

The Sourcegraph plugin for Claude Code accepts plain-language prompts in addition to its slash commands, `/sourcegraph:sg-search` and `/sourcegraph:sg-file`. Its marketplace listing gives three example prompts:

- "Search for all uses of the deprecated handleAuth function and show me which repos still depend on it."
- "Find recent commits that modified database migration files across all backend repos."
- "Trace where the UserSession type is defined and list every file that references it."

Owen can type requests of this kind in Claude Code once the environment variables `SOURCEGRAPH_ENDPOINT` and `SOURCEGRAPH_ACCESS_TOKEN` are set, and the plugin reaches his Sourcegraph instance via MCP.